# Decision guide: what belongs in an MCP request's `_meta`

Clients and servers in the Model Context Protocol (MCP) use `_meta` to attach metadata to their interactions. Its base type, `MetaObject`, is `Record<string, unknown>`. For requests in protocol version 2026-07-28, `RequestMetaObject` extends that base with five defined keys.

**Which keys can never be skipped?** `"io.modelcontextprotocol/protocolVersion"` and `"io.modelcontextprotocol/clientCapabilities"` are required. The other three are optional.

**Should the client identify itself?** Yes, unless it is specifically configured not to. Clients SHOULD send `"io.modelcontextprotocol/clientInfo"` on every request, as an `Implementation` object such as `{"name": "ExampleClient", "version": "1.0.0"}`, where `name` and `version` are the required fields. The value is self-reported and unverified, meant for display, logging and debugging. Servers SHOULD NOT alter their behavior or base security decisions on it.

**Are progress updates wanted?** Add the optional `progressToken`.

**Are log messages wanted?** Add `"io.modelcontextprotocol/logLevel"`, keeping in mind that it is deprecated. Its value type, `LoggingLevel`, follows the RFC-5424 syslog severities: `"debug"`, `"info"`, `"notice"`, `"warning"`, `"error"`, `"critical"`, `"alert"` and `"emergency"`. SEP-2577 deprecates that type as of 2026-07-28, and it remains specified for at least twelve months.

**Where does a pagination cursor go?** It sits beside `_meta`, not inside it. `PaginatedRequestParams` pairs the required `_meta` with an optional `cursor` string such as `"eyJwYWdlIjogMn0="`. This opaque token marks the current position, and the server should return results that come after it.

**Can other keys be added?** `RequestMetaObject` accepts further string keys that follow the `MetaObject` naming rules. Some names are reserved by MCP for protocol-level metadata, and implementations MUST NOT make assumptions about their values. Specific schema definitions can reserve additional names for their own purposes.